**New to this. I added a plugin, so how do I actually get Claude to use its skill in a normal chat? Is there a button?**

In chat on claude.ai or the Claude desktop app, you can simply describe your task. When it matches one of the plugin's skills (instructions Claude follows for a kind of task), Claude loads that skill.

To choose one yourself:

1. Type `/` in the message box. A menu lists your skills, each with the name of the plugin it came from.
2. Narrow the list by typing the plugin's name, or `plugin-name:skill-name`.
3. Select the skill.

If the skill uses one of the plugin's connectors, connect that connector first.